**Q: Model wrote a huge answer and my grader crashed on it. I count that as a fail for the model, yeah?**

No. According to the audit checklist in Anthropic's eval-audit-and-sweep skill (`references/audit.md` in the cwc-workshops repository), a grader crash is an infrastructure failure and should be recorded as one, not charged to the model. The checklist asks you to confirm that the grader won't truncate, time out or crash on the longest output a model might produce. It also flags the quieter version of the problem: a grader that silently clips its input will mis-score answers that are long but correct, since it never reads the whole response.